Renaming a class broke a city-bus journey planner. Its dispatch code compares `toolUseBlock.name()` with `"find_route"`, and after a refactor turned `FindRoute` into `RouteSearchTool`, the comparison stopped matching Claude's tool calls.

The cause is a default in the Anthropic Java SDK. For a tool class registered with `addTool(Class<T>)` on the beta `MessageCreateParams` builder, the tool name is the simple name of the class converted to snake case. The new class name therefore produced `route_search_tool`. Annotating the class with `@JsonTypeName` sets a different tool name, and the SDK uses that value as written:

```java
@JsonTypeName("find_route")
@JsonClassDescription("Find a bus route between two stops")
static class RouteSearchTool {
    public String fromStop;
    public String toStop;
}
```

Claude's tool calls now carry `find_route`, `toolUseBlock.name()` returns it, and the Java class can be renamed again with no change to the dispatch code.